When a Go program needs to see which workspaces an organization has, the request is GET /v1/organizations/workspaces. The Anthropic Go SDK hands the answer back as a `*pagination.Page[anthropic.Workspace]` and an `error`. No workspace ID string is passed, only a context and an `anthropic.OrganizationWorkspaceListParams` query, named `query` in the example. The method to call is `client.Organization.Workspaces.List`.

```go
page, err := client.Organization.Workspaces.List(ctx, query)
```